Teammates at a small software agency keep asking the project lead whether a release has begun. He would rather the chat room be told automatically, with the plan attached. The example deployment-orchestrator agent in the sample `enterprise-devops` Claude Code plugin, which appears in the plugin-structure skill of Anthropic's plugin-dev plugin, sends updates via Slack and PagerDuty. Its Slack code looks like this:

```javascript
const { SlackClient } = require('${CLAUDE_PLUGIN_ROOT}/lib/integrations/slack')
await SlackClient.notify({
  channel: '#deployments',
  message: 'Deployment started',
  metadata: deploymentPlan
})
```

`SlackClient` is loaded from the plugin's shared `lib/integrations/slack` module, and `${CLAUDE_PLUGIN_ROOT}` keeps that path portable. The `notify` call takes an object with `channel`, `message` and `metadata`, and the example passes the deployment plan as `metadata`, so the plan travels with the announcement.